**We're well under 600 requests a minute but still see 429s from the Compliance API. How is that possible?**

The shared budget of 600 requests per minute per parent organization is only one of the limits that can produce a 429 `rate_limit_error`. Four more apply to particular requests:

* The remote session endpoints, which cover sessions that run in the cloud, have a second request budget.
* The remote session list has a lower limit when called with `order_by=updated_at`.
* The Security posture endpoint has its own lower limit.
* Your parent organization has a separate delete budget, which project or file deletes in the new projects experience can use up.

Look at which endpoint refused you. Also remember that other keys under the same parent count toward the shared 600.